**Q: Need to reproduce Claude's image downscaling in our own backend. What's the algorithm, and any gotchas outside Python?**

This Python function returns the size before padding. It keeps a size that already fits, swaps sides for portrait images, and otherwise binary-searches for the widest size that fits.

```python
import math

def resized_size(width, height, max_edge, max_tokens):
    def fits(w, h):
        return (math.ceil(w / 28) * 28 <= max_edge and math.ceil(h / 28) * 28 <= max_edge
                and math.ceil(w / 28) * math.ceil(h / 28) <= max_tokens)
    if fits(width, height):
        return width, height
    if height > width:
        h, w = resized_size(height, width, max_edge, max_tokens)
        return w, h
    aspect = width / height
    lo, hi = 1, width  # lo always fits; hi never fits
    while lo + 1 < hi:
        mid = (lo + hi) // 2
        if fits(mid, max(round(mid / aspect), 1)):
            lo = mid
        else:
            hi = mid
    return lo, max(round(lo / aspect), 1)
```

Pass 2576 and 4784 for Claude 4.7 and later models, or 1568 and 1568 for all others. The gotcha is rounding: Python's `round()` sends exact halves to the even neighbor (818.5 becomes 818), as the Claude API does, and a port must do the same.